**How authentication works on Claude Models on Google Cloud (Anthropic managed)**

Claude Models on Google Cloud (Anthropic managed) is the Anthropic-operated Claude API reached through a Google Cloud project. Identity and permission both come from Google. The platform's SDK clients, which are in beta, obtain a Google access token from Application Default Credentials, Google's mechanism for finding credentials in the running environment. Three setups cover the common cases:

- On a developer's machine, run `gcloud auth application-default login`.
- On Google Cloud, the attached service account is used.
- With a key file, set `GOOGLE_APPLICATION_CREDENTIALS`.

Google's Workload Identity Federation and service account impersonation are supported too, since both operate through Application Default Credentials.

A token proves who is calling, and an IAM role decides whether the call is allowed. Whichever identity makes the requests must hold `roles/claude.user` on the project.

API keys have no place in this design. The SDK clients disregard `ANTHROPIC_API_KEY`, `ANTHROPIC_AUTH_TOKEN` and `ANTHROPIC_BASE_URL`, and the Claude Console has no way to create a key for the organization behind this platform. A Python client is therefore constructed with no secret at all:

```python
from anthropic import AnthropicGoogleCloud

client = AnthropicGoogleCloud(
    project="my-project",
    workspace_id="wrkspc_...",  # from Claude Console, Settings > Workspaces
)
```

Because Google sits in the request path, a 403 response may originate there. The first two things to verify are that the `claude.googleapis.com` service is enabled on the project and that the caller has `roles/claude.user` or `roles/claude.admin`. Organization-level routes, whose paths begin with `/v1/organizations/`, require `roles/claude.admin`.